# Role Values Compared: Console and API Versus Claude Enterprise Organizations

Roles appear in two places in `anthropic_organization_user`, the data source of the Anthropic Terraform provider (public beta) that reads a User of an Anthropic organization. One is the read-only `role` attribute, which reports the User's organization role. The other is the `roles` filter nested under `find_one_by`, which narrows a lookup by role.

The `role` attribute has nine available values: "admin", "billing", "claude_code_user", "developer", "managed", "membership_admin", "owner", "primary_owner" and "user". The filter does not accept all nine in every organization, because its accepted values depend on the organization type.

| Value for `find_one_by.roles` | Console and API organizations | Claude Enterprise organizations |
|---|---|---|
| `admin` | Accepted | Not listed |
| `billing` | Accepted | Not listed |
| `claude_code_user` | Accepted | Not listed |
| `developer` | Accepted | Not listed |
| `managed` | Not listed | Accepted |
| `membership_admin` | Not listed | Accepted |
| `owner` | Not listed | Accepted |
| `primary_owner` | Not listed | Accepted |
| `user` | Accepted | Accepted |

Each organization type accepts five values, and `user` is the only one that they share. Together the two sets cover the nine values of `role`.

The matching rule is the same whichever values are supplied. An item passes when its `role` equals any one of the listed values, since the filter is repeatable and its values are OR'ed. In a Claude Enterprise organization, a list of `owner` and `primary_owner` therefore matches either role. An empty `roles` list matches nothing.